An oral history project cuts its interview transcripts into passages by hand and gives them to Claude as custom content documents in the Citations feature. It is adding an archive search, and the developer wonders whether retrieved material needs a new way of cutting and highlighting.

Search result blocks on the Claude Messages API use the same citation model as custom content documents. In both, the developer supplies the text blocks, and a citation refers to a range of those blocks by index. The existing passages can become the text blocks in a `search_result` block's `content` array, next to a `source`, a `title` and `"citations": {"enabled": true}`.

A citation of a search result has the type `search_result_location`. It marks the range with `start_block_index` and an exclusive `end_block_index`, and `cited_text` holds exactly those blocks' text. Smaller passages give finer citation boundaries, and one combined block is returned in full.